Instructions that say to open **Discover** or **Build** may not match what you see in the Microsoft Foundry portal. Those menus belong to the newer layout, where **Discover** > **Models** finds Claude models and **Build** > **Models** shows deployments. In the classic layout, the same jobs are done in **Model catalog** (deploying) and **My assets** > **Models + endpoints** (viewing deployments and endpoint details). Which layout appears depends on whether the **New Foundry** toggle is on or off.